**Checklist before filtering remote sessions by project**

Before asking the Claude Compliance API (Claude Enterprise only) for the remote sessions of particular projects, confirm five things:

1. You are naming at least one project and no more than ten.
2. List projects shows `is_coordinated` as `true` for each, meaning it is in the new projects experience.
3. Their combined session count is 5,000 or fewer.
4. No `user_ids[]` values are in the request.
5. A single organization is in scope.

Missing any of these produces a 400. With all five met, send the IDs as `project_ids[]` to `GET /v1/compliance/apps/sessions/remote`.